**Claude Code v2.1.295 and marketplace submodules**

Claude Code v2.1.295 and later versions fetch only those git submodules of a marketplace repository that hold plugin files. A marketplace is a catalog that Claude Code installs plugins from. Versions before v2.1.295 fetch every submodule, and that step alone can consume the 120 seconds a clone gets by default. If large submodules are behind a `Git clone timed out after 120s` error, update Claude Code.